**Q: I saw Zapier in the Claude marketplace. What does it actually add to Claude?**

Zapier appears in the Claude marketplace at claude.com/marketplace/plugins/zapier-connector as a connector that links Claude to 10k+ apps. Its listing describes three uses. First, you can take one-off actions directly from a chat, such as posting an update or looking up a record. Second, you can build automations that run on their own. Third, you can manage your app connections in one place. The listing sums this up as automating workflows across 10k+ apps, with triggers and actions for services such as Facebook Lead Ads, Typeform, LinkedIn, Instagram, YouTube, Google Ads, Telegram and webhooks.